A technical writer at a logistics company is following the official instructions for a library that her team uses to call Claude from a Node.js backend. She notices a paragraph that could be clearer and wants to tell the maintainers, but she can't find the page among the library's files on GitHub.

The library is the Anthropic SDK for TypeScript, published on npm as `@anthropic-ai/sdk` and developed in the GitHub repository anthropics/anthropic-sdk-typescript. Its documentation lives at platform.claude.com/docs/en/api/sdks/typescript, and the README points to the same address for the full documentation. The repository's CONTRIBUTING.md gives one route for suggesting documentation changes: open an issue. So the writer opens an issue on anthropics/anthropic-sdk-typescript and describes the paragraph and the wording she proposes.